**`CLAUDE_CONFIG_DIR` and the first-run setup screens**

`CLAUDE_CONFIG_DIR` tells Claude Code which configuration directory to use in place of `~/.claude`. When it points to a fresh directory, the first launch takes you through the first-run setup screens again. Their return is a sign that the clean configuration directory is in effect. This Bash or Zsh command, run from an empty directory, is one such launch:

```bash
CLAUDE_CONFIG_DIR=~/claude-clean/config claude --setting-sources user
```